After the annual wage review, a finance manager at a fabrication plant needs the hourly labor figure used in quotes changed, without walking through the whole setup again.

With the Claude for Manufacturing plugin she says "update our labour rate". That re-runs step 10 of the `onboarding` skill, the step that collects commercial rates, for that one rate only. She sees the current state against the proposed value and gives a yes. Then only that line of the plant's rates file is rewritten, and the private rates page in her Claude account is saved again.

If she instead wants recorded rates removed, she says "clear our rates". The named rates go back to **not set** after the same yes. A rate that is not set on the rates page, and has no environment variable either, blocks the quote lines it feeds.